A bookkeeping agent reconciles accounts overnight using each client's own token, but the token expires within 1 hour and the developer keeps asking clients to come back. The clients are already linked through Linked billing, in beta on the Claude API, so they pay from their own Claude organization.

A refresh token fits here: it gets new access tokens without asking the customer again. To give one to a linked customer:

1. On the OAuth app's **Permissions** tab in the Claude Console, turn on **Offline access**.
2. Have the customer approve again, meaning the same approval as the first time, with the existing user profile and no unlinking. Ask for these scopes:

```
billing:attribution offline_access
```

3. Replace the stored connection ID with the new one that the code exchange returns.

A request sent within a few minutes of the scope change can get `invalid_scope`. Wait and send it again.